**`environment.id` and the `env_` prefix**

`environment.id` reads the identifier from the object that `client.beta.environments.create` returns in the Anthropic Ruby SDK. Environment IDs in Claude Managed Agents start with `env_`. The value is what a session later receives as `environment_id`.

```ruby
puts "Environment ID: #{environment.id}" # env_...

session = client.beta.sessions.create(
  agent: agent.id,
  environment_id: environment.id
)
```

Here `environment` and `agent` are the objects returned by their create calls.